Searching on the local machine is split across four tools in one Claude marketplace extension: one to start a search, one to get more results, one to stop a search and one to list searches. Their exact names are `start_search`, `get_more_search_results`, `stop_search` and `list_searches`. They belong to Desktop Commander, which gives Claude access to the user's files and terminal.